# Troubleshooting: Claude Sonnet 5 is not calling your web search tool

**Symptom.** Your application gives Claude Sonnet 5 a web search tool, but the model answers without searching when you expected a search.

**Check whether thinking is off.** Look in the request for this field:

```text
thinking: {type: "disabled"}
```

Claude Sonnet 5 uses adaptive thinking when the request has no `thinking` field. Disabling it lowers the likelihood that the model reaches for tools or thinks about searching. If you want to keep thinking disabled, write a direct nudge into the system prompt so the tool calls you rely on still happen.

**Check the effort level.** The effort parameter sets how much intelligence you get for your token spend, and it also acts as a lever on tool usage. The `high` and `xhigh` settings produce substantially more tool calls from Claude Sonnet 5 in agentic search and coding. The default is `high`, so look for a place where it was lowered.

**Check what the prompt says about the tool.** Prompting can raise tool use too. Tell the model when to use its tools and how to use them properly. For web search, describe clearly why it should search and how. For example:

```text
Use the web search tool when the user asks about recent product
releases, because that information changes often. Search for the
product name and version before you answer.
```

**Keep literalism in mind.** Claude Sonnet 5 reads prompts literally, particularly at lower effort levels, and does not infer requests you never made. It also does not silently extend an instruction from one item to another, so name each kind of question that should trigger a search.